A warehouse dispatch screen shows Claude's route notes as they arrive. If the text goes silent midway, dispatchers stare at a half-finished note for five minutes before an error appears. The developer lowered `timeout`, and nothing changed.

In the Anthropic TypeScript SDK (`@anthropic-ai/sdk`), `timeout` on a streaming request covers only the wait for response headers. Silence after that falls under a different option, `streamIdleTimeout`. By default, a stream that has started fails after 5 minutes with no data. The option takes milliseconds, or `null` for no limit, and can be set on the client or on a request.

```typescript
import Anthropic from "@anthropic-ai/sdk";

const client = new Anthropic({
  streamIdleTimeout: 60 * 1000 // 1 minute with no data
});
```

Now a stalled note fails after a minute. Going the other way on Node.js, past 5 minutes, also requires raising the separate 5-minute limit of `fetch`.